Merger models, deal tracking, and data packs come under a feature group called Transaction Support. Strip profiles and pitch decks with branded templates come under Presentations. Confidential Information Memorandums (CIMs), teasers, process letters, and buyer lists come under Deal Materials. Those three groups together make up the feature list of the Investment Banking Plugin in Anthropic's anthropics/financial-services GitHub repository.